`unavailable` is one of the types that `stop_details.resumption` can report under Resumable Messages, the Claude API beta (header `resumption-2026-10-08`) for resuming paused turns. It can accompany the stop reasons `max_tokens`, `server_timeout` and `pause_turn`, and it marks a stop without an `available` resumption token. Enabling the feature guarantees that every response has `stop_details`, but it does not guarantee a token. Such a turn can still be continued even though the token is missing. Since the set of types can grow, an application should look for `available` and read `stop_reason` whenever it finds anything else.